Giving developers one place to build, test, and iterate on AI deployments, working with both Claude and their teammates, was Anthropic's stated aim when it redesigned its developer tooling. The product it rebuilt for this purpose was the Anthropic Console. Access was not limited to a subset of accounts: at the announcement, Anthropic said the upgraded version was "now available to all users."